Upload layout rules for a custom Agent Skill depend on the `skills-2025-10-02` beta header of the Claude Skills API. With the header, files must sit inside a top-level directory whose name matches the Skill `name`. Without it, `SKILL.md` may be placed directly at the root of the upload. The choice has no effect on storage, as the stored paths come out the same for either layout.